A regional sales manager has been opening a new Claude chat for each deliverable: one for the spreadsheet, one for the memo, one for the slides. Each time he uploads the same CSV of quarterly figures and explains the context again, assuming a conversation can only deal with one document.

That workaround is unnecessary. With code execution and file creation, available to Free, Pro, Max, Ultra, Team and Enterprise users on the web, Claude Desktop and Claude Mobile, Claude handles multiple files within a single chat, so a comprehensive multi-file report or analysis fits in one conversation. He can upload the CSV and write:

```
Build a financial model in Excel from this CSV, write a Word memo summarizing it, and make a PowerPoint to share the results.
```

Each upload and each download is capped at 30MB per file, and creating files uses more of his plan's limit than normal chat.